A developer at a furniture retailer pastes the whole returns handbook into the system prompt of a support agent built on the Claude API. Most customers only ask where their order is, yet every request carries the handbook.

Large, rarely used reference material like this belongs behind a custom lookup tool. The Claude Cookbook's cost optimization guide (August 9, 2026) does this with an underwriting manual of about 11K tokens. It removes the manual from the system prompt and defines a tool named `read_manual`, described as "Look up a section of the underwriting manual.", with one `section` parameter that takes a number or heading such as `'4.2'` or `'Exclusions'`. The shortened system prompt says the manual can be consulted via `read_manual` when a specific rule is needed.

The trade-off is that the handbook now costs a tool turn each time it is needed.